**Q: Which levels can a channel's on/off state or environment come from?**

A: The `anthropic_beta_claude_tag_slack_channels` data source of the Anthropic Terraform provider reports this in two places. `items.sources.enabled` covers the setting for whether Claude is on, and `items.sources.environment_id` covers the setting for the environment Claude's sessions run in. Each has the same six read-only attributes for the settings level a value comes from: `default`, `slack_channel`, `slack_default`, `slack_grid_channel`, `slack_parent_channel` and `slack_workspace`. For both settings, the nearest settings level that sets the value decides.